Documents held in Everlaw, Relativity, DISCO or Aurora can reach a case timeline by one of two routes. The first needs an available connector to the eDiscovery platform, and it retrieves material filtered by custodian and date range. The second applies when there is no connector, and it relies on the user supplying an export. Both routes are defined in the "Pull + read" step of `/chronology`, the timeline-building skill of the litigation-legal plugin that Anthropic publishes in anthropics/claude-for-legal.